Rewriting `/tmp/gha-jwt` on a schedule is one way to supply fresh GitHub identity tokens during a long GitHub Actions job that federates to the Claude API with Workload Identity Federation. The other way skips the file path and has the Anthropic SDK rely on something that calls `ACTIONS_ID_TOKEN_REQUEST_URL` itself, known as a token provider. Java jobs lack that choice, so they keep the file named by `ANTHROPIC_IDENTITY_TOKEN_FILE` current by refetching periodically or in a background loop.